Which credentials should a job use when it checks an end customer's enforcement state, edits their details or deletes their Claude Platform user profile? It should use the same ones that created the profile, which belong to the organization that created it. The job also has to identify the profile, and for that it needs the value saved at creation time, the `uprof_` ID.